**How to publish a new ad with the ad-manager skill**

In Anthropic's small-business plugin, the ad-manager skill's Change Playbook ranks publishing a new ad as the skill's highest-risk action. A live ad is public, it carries the owner's brand, and its spending begins immediately. Claude is given the following procedure.

**Run three checks before publishing, every time.**
1. The destination link works and leads where the ad promises. A broken link burns the whole budget on nothing.
2. Every claim in the copy is true, including prices, guarantees, response times and licenses. Legal responsibility for what the ad says rests with the owner.
3. The copy contains no claim that the owner did not make. A guarantee, discount or credential is never invented to strengthen it.

**Show the whole ad ahead of the approval gate.** The owner sees headline, body, image, destination link, call to action, audience and budget exactly as they will appear. The image is the Canva asset, or the brief if Canva is not connected.

**Ask for a yes on this ad alone.** The playbook's sample block reads:

```
Change:      Publish new ad "Tune-Up — Straight Answer v2" to Spring Tune-Up
Headline:    <exact text>
Body:        <exact text>
Image:       <the Canva asset, or the brief if Canva is not connected>
Goes to:     <exact destination URL>
Costs today: USD 0 — new ad
After:       Shares the existing USD 1,840 monthly campaign budget
Net:         No new spend. Splits budget with the 2 ads already running.
Reversible:  Yes, pause any time
Proceed?
```

Changes are never bundled, and a yes expires if the conversation moves on and comes back.

**Adjust for CSV mode.** There the block ends with a numbered Ads Manager click path in place of "Proceed?", followed by an offer to read the next export in two weeks.